**When my CI job calls the Claude API with a federated token, who is it acting as, and can I create that identity from code?**

It acts as a service account. In Workload Identity Federation (WIF) on Claude Platform, a service account is the non-human identity behind a federated token, and its ID starts with `svac_`.

You can create one through the Admin API, authenticated with an OAuth bearer token that has the `org:admin` scope. Give it a name and set `organization_role` to `developer`. In the Python SDK:

```python
client = anthropic.Anthropic()

service_account = client.organization.service_accounts.create(
    name="inference-worker", organization_role="developer"
)

print(f"id: {service_account.id}")
print(f"name: {service_account.name}")
```

A federation rule then binds an issuer, which is your registered identity provider, to this account, so matching JWTs can mint tokens that act as it.